A consultancy's billing script downloads November's Claude cost split by project and cost code, then re-adds the lines itself to get one figure per code.

The Usage and Cost Analytics API can do that summing. The script's request groups by `claude_project_id` and `tags.claude_project[cost_code]`, where `cost_code` is the key of a project tag, a label on a claude.ai project. Dropping `claude_project_id` yields one total for each tag value, as in this Python SDK call:

```python
client = anthropic.Anthropic()

rows = client.beta.organization.analytics.cost.list(
    starting_at="2026-11-01T00:00:00Z",
    ending_at="2026-12-01T00:00:00Z",
    group_by=["tags.claude_project[cost_code]"],
    limit=1000,
)
```

The opposite edit, keeping `claude_project_id` and removing the tag value, returns one total per project. When the consultancy needs rows for a single project or a single code, it adds a project or project tag filter. These groupings are in beta, for Claude Enterprise organizations with access to project tags.